`TraceContextPropagator`, imported from `OpenTelemetry\API\Trace\Propagation\TraceContextPropagator`, is the propagator that a tracing setup for the Anthropic PHP SDK registers explicitly. Its instance comes from `getInstance()` and is passed to `setPropagator()` within the `Sdk::builder()` chain. The step is there because OpenTelemetry for PHP, when it is built in code, does not register any propagator itself.

```php
use OpenTelemetry\API\Trace\Propagation\TraceContextPropagator;
use OpenTelemetry\SDK\Sdk;

Sdk::builder()
    ->setTracerProvider($tracerProvider)
    ->setPropagator(TraceContextPropagator::getInstance())
    ->buildAndRegisterGlobal();
```